**Q:** Quick check on the Anthropic Rust SDK: calling `tools([…])` throws away whatever tools I set earlier, while `add_tool(…)` keeps them. Right?

**A:** Correct. By the conventions in the CLAUDE.md of anthropic-sdk-rust, `tools([…])` replaces a list and `add_tool(…)` appends to it. Both fit the crate's general way of building values: you call `new(required…)` with the required values, then use setters that are named after the field they set. The same conventions fix what a simple helper gives back: a helper that sends one request returns a `Call`.